A developer estimating costs for a warehouse inventory assistant notices that its Claude model ID on Amazon Bedrock is `us.anthropic.claude-opus-4-6-v1`, copied from an example. He wants to know what the `us.` part buys and what it costs.

That prefix selects a regional endpoint, also called CRIS. Regional endpoints on `bedrock-runtime` route traffic through specific geographic regions, and they are required for data residency and compliance requirements. On Claude 4.5 and later models, outside AWS GovCloud, they carry a 10 percent pricing premium over global endpoints. The assistant runs Claude Opus 4.6 in `us-west-2`, so the premium applies.

An application with a data residency or compliance requirement needs the regional endpoint. The inventory assistant has none, so it can switch to `global.anthropic.claude-opus-4-6-v1`, a global endpoint that routes dynamically and has no premium.